# Which stop command fits your deployment? Self-hosted Claude Managed Agents

Once a session's agent is paused, an administrator stops its sandbox by hand in three stages: stop the sandbox, force-stop the work item (the session's entry in the environment's queue), and revoke and replace the credentials that the sandbox could read. The command for the first stage depends on where the sandbox runs.

| Deployment | What to stop | How it is found |
|---|---|---|
| Docker Compose | The container | Label `cma-server.session` |
| GKE | Only the pod | `sandboxes` with label `anthropic.com/session-id` |
| Other Kubernetes | Only the pod | `sandboxclaims` with the same label |
| Your own workers | The container or VM running the session's tools | Depends on your setup |

For Docker Compose, one command is enough:

```bash
docker kill $(docker ps -q --filter label=cma-server.session=<session_id>)
```

The two Kubernetes variants differ in the lookup. On GKE:

```bash
SANDBOX=$(kubectl -n cma get sandboxes \
  -l anthropic.com/session-id=<session_id> \
  -o jsonpath='{.items[*].metadata.name}')
```

On any other Kubernetes:

```bash
SANDBOX=$(kubectl -n cma get sandboxclaims \
  -l anthropic.com/session-id=<session_id> \
  -o jsonpath='{.items[*].status.sandbox.name}')
```

Both continue in the same way, resolving the pod's name in case it differs from the sandbox's:

```bash
POD=$(kubectl -n cma get sandbox "${SANDBOX:?}" \
  -o jsonpath='{.metadata.annotations.agents\.x-k8s\.io/pod-name}')
kubectl -n cma delete pod "${POD:-${SANDBOX:?}}" --grace-period=1
```

The reason for deleting nothing beyond the pod is the `/workspace` volume. It goes with the `sandbox` object on GKE, and with the `sandboxclaim` and `sandbox` objects on other Kubernetes clusters.

An empty result on any platform is a cue to recheck the session ID along with the Docker host or the namespace. Kubernetes operators have one more duty in this stage, which is to stop any of the session's pods that show `Terminating`.